To save a step, a developer at a kayak-tour company has his rotation script load an environment file written on install day, half a year ago. The file holds the identity credential that originally set up Claude's path to the tide-and-trip server.

One line in that file is no longer usable. For an MCP tunnel (research preview on Claude Platform) deployed with Docker Compose and programmatic access, `ANTHROPIC_IDENTITY_TOKEN` is an OIDC JWT, and it will have expired since install. Each tunnel token rotation needs a new one, minted as described in the Workload Identity Federation provider guide for the host's environment. After incrementing `--token-version` in `docker-compose.yaml` and exporting the federation rule and organization IDs, the script runs:

```bash
export ANTHROPIC_IDENTITY_TOKEN=...   # freshly minted
docker compose run --rm setup
```

The script needs no revocation step afterwards: the setup component authenticates with Workload Identity Federation, so there is no API token to revoke.